A developer at a dental practice network already has a working Zoom meetings integration with throttling tuned to the account's plan. Management now wants the company's Zoom calling service connected as well, and she assumes the same throttle settings will carry over.

That assumption needs checking. The Zoom plugin's `build-zoom-rest-api-app` skill, in the anthropics/knowledge-work-plugins repository, notes that Zoom Phone has separate rate limits. The numbers she used for her meetings work are therefore not a safe guide for Phone API calls.

For integrating Zoom Phone, the skill lists two documents in order. The first is `references/phone.md`, which lists the Phone API endpoints. The second is `concepts/rate-limiting-strategy.md`, which the skill cites for the separate Phone rate limits. She should read both and set her Phone request pacing from the Phone limits.